**Q: Does procedure-coding in Claude for Healthcare give me diagnosis codes too?**

No. The Claude for Healthcare plugin splits the work between two sibling skills. The procedure-coding skill assigns procedure codes, meaning CPT and HCPCS Level II codes, from encounter documentation. Diagnoses belong to the `icd10-cm` skill, which turns clinical notes into claim-ready ICD-10-CM diagnosis codes via the ICD-10 connector. For an encounter that needs both kinds of code, `icd10-cm` handles the diagnosis side and procedure-coding handles the procedure side. Both skills are in the same plugin in the anthropics/healthcare repository, and both are experimental and not validated for clinical use.